Deciding where a file belongs in a plugin skill depends on its kind. A utility script like `validate.sh` goes in `scripts/`, a working code example like `sample-config.json` goes in `examples/`, and detailed documentation that loads on demand, like `patterns.md` or `advanced.md`, goes in `references/`. Core knowledge belongs in `SKILL.md`, the required file. Anthropic lays out this arrangement as the Skill Directory Structure in the component schemas of its create-cowork-plugin skill, in the repository anthropics/knowledge-work-plugins.